**Finding out what an MCP server offers**

Before writing `allowedTools` entries for the Claude Agent SDK, it helps to know which tools an MCP (Model Context Protocol) server has. There are three routes. The server's own documentation can be checked. Claude can be asked to list the tools available from the server. Code can also read the `system` message with subtype `init` and pick out names beginning with `mcp__` from its `tools` array, keeping in mind that a server that hasn't connected and has no cached tool list won't appear.